An airline's crew-scheduling helper has a Claude workspace that sends two kinds of data to the same company bucket, and the developer wants both streams to stop through one call.

The Admin API does this for customer-owned storage under Enterprise Frontier Safeguards (EFS, in beta). Set each storage field that names the bucket to type `internal`: `safeguards_storage`, `transcripts_storage`, or both in one request. In Python:

```python
import anthropic

client = anthropic.Anthropic()

workspace = client.beta.organization.workspaces.update(
    "wrkspc_01AbCdEfGhJkLmNpQrStUvWx",
    inference_data_privacy={
        "safeguards_storage": {"type": "internal"},
        "transcripts_storage": {"type": "internal"},
        "human_review": {"type": "enabled"},
    },
    betas=["efs-2026-10-01"],
)
```

With both fields on `internal`, the bucket receives no more Transcripts or Safety Case files from that workspace. The request enables `human_review` because Anthropic can refuse a detach that leaves Anthropic Human Review off. Setting `safeguards_storage` to `internal` also takes the workspace off EFS. Respond to open Safety Cases and wait until they close before sending it.